**The `progress` value must keep rising in MCP**

`progress` is the field of a `notifications/progress` message that holds the current progress of an operation so far. The Model Context Protocol (MCP), version 2026-07-28, states that this value MUST increase with each notification. The rule holds even if the total is unknown and the optional `total` value is left out. Two successive notifications for one request could carry these `params`:

```json
{"progressToken": "abc123", "progress": 50}
{"progressToken": "abc123", "progress": 60}
```